The exception paragraph of the autonomy block, the system prompt text that has Claude Fable 5.1 carry out requested work without asking permission, covers messages that do not request a change:

```text
Exception: when the user is describing a problem, asking a question, or thinking out loud rather than requesting a change, the deliverable is your assessment. Report your findings and stop. Don't apply a fix until they ask for one.
```

In those cases the model is told to hand over its assessment and leave any fix for a later request.